**Q: I had the impression that XMemo for Claude is only a connector and brings no skills of its own. Is that right?**

No. The XMemo plugin, a shared-memory plugin in the Claude marketplace, includes six skills in addition to its Xmemo connector. They are `audit-progress`, `brainstorm`, `checkpoint`, `distill-session`, `get-started`, and `handoff-work`. In brief, `audit-progress` checks progress against the approved plan, `brainstorm` runs a structured brainstorm grounded in XMemo, and `checkpoint` saves a working checkpoint for the current project. The `distill-session` skill condenses a conversation into retrieval-ready outcomes, `get-started` helps a new user reach a first result, and `handoff-work` prepares or receives a handoff between Claude sessions or compatible AI agents.